**A report day with usage in too many groups**

Reports in the Claude API's beta Organization API can return only a limited number of groups. When usage on one day of the report is spread over more groups than that, the request is answered with HTTP status 400, and the caller should switch to the endpoint named in the error message. This condition is reported under the code `too_many_report_groups`, whose details type is `BetaTooManyReportGroupsErrorDetails`.